**Waiting on sandbox output? Answer the client tool first**

An application receives a Claude API response with two calls in it: one to its own inventory lookup tool and one to the code execution tool. The sandbox call shows no output, and this is the expected behavior when the two kinds of call come together. The output shows up in a subsequent response, and only after the application has done its part by returning the `tool_result` blocks for its client tools.